**Project tags in Claude Enterprise (announcement)**

Project tags are a Claude Enterprise feature that Anthropic announced in beta on the Claude changelog on November 6, 2026. With them, an organization tags its projects with charge codes or client-matter numbers and then sees most project spend grouped by tag. The changelog entry is titled "Project tags show Claude Enterprise spend by cost code" and lists Enterprise as the account type. The grouping covers most project spend rather than all of it, since some Claude products fall outside the feature.